**Decision guide: what to do with a Messages API response when tools are defined**

The Claude Messages API returns one message per request, so a tool call splits an answer over two requests, and your code has to decide after each response whether to send another. The `stop_reason` field settles that decision.

**When `stop_reason` is `tool_use`, send another request.** Claude has called a tool and is waiting for the result. This response from `claude-opus-5-6` is an example:

```json
{
  "id": "msg_014p7gG3wDgGV9EUtLvnow3U",
  "role": "assistant",
  "content": [
    { "type": "thinking", "thinking": "", "signature": "EosnCkYICxIMMb3L" },
    {
      "type": "tool_use",
      "id": "toolu_01T1x1fJ34qAmk2tNTrN7Up6",
      "name": "get_weather",
      "input": { "city": "San Francisco" }
    }
  ],
  "model": "claude-opus-5-6",
  "stop_reason": "tool_use",
  "usage": { "input_tokens": 610, "output_tokens": 74 }
}
```

The `tool_use` block tells you which tool to run (`name`), what to pass it (`input`) and how the call is identified (`id`). It is not necessarily the first item in `content`. Here a `thinking` block with a signature and no text comes before it, so look for the block by its `type`. Your code builds the next request from this response.

**When `stop_reason` is `end_turn`, stop.** The answer is in a `text` block, such as `{ "type": "text", "text": "Bring a windbreaker, sunglasses, and water." }`. The same response includes `id`, `role: "assistant"`, `model` and a `usage` object with `input_tokens` and `output_tokens`.

**When it is neither,** remember that these are not the only stop reasons. Code that assumes only two values exist is incomplete.